**Can Cowork be set up for accounting routines like reconciliations, or am I explaining the process from scratch?**

It can be customized with plugins. In Cowork, Anthropic's way of using Claude in the desktop app, a plugin is a bundle of skills and connectors. Skills specify how to complete a task, and connectors link to data on other platforms.

Anthropic's February 5, 2026 article on Claude Opus 4.6 gave its corporate finance plugin as an example, covering common workflows like journal entries, variance analyses, and reconciliation. Users can also build their own plugins to match how they like to work.